**Are newer Claude Desktop builds better at applying changes on the fly?**

*We tweak our organization's instructions fairly often in the Enterprise Admin Console, and I remember people needing to relaunch to get them. Has that improved? Same question for SSH hosts.*

Yes, starting with Claude Desktop 20.24353.0. From that version, a wider set of changes made in the Enterprise Admin Console, the browser console where Anthropic hosts your Claude Desktop 3P configuration, applies to a running app with no relaunch. Examples include edits to your organization's instructions, edits to the allowed SSH hosts, and changes to many managed MCP servers.

Note the word "many": don't assume every managed MCP server change is covered. And the behavior depends on each device running 20.24353.0 or later.